**I figured a read-only plugins key only exposes what an admin already sees in claude.ai. Members' personal plugins stay out of reach, right?**

That assumption is wrong. In a Claude Enterprise organization, each member can have personal marketplaces, which are containers for their own plugins. Through the Plugins API, a key with any one of `read:plugins`, `read:org_audit` or `read:compliance_org_data` can download the files of plugins in those personal marketplaces. This extends to files that the admin settings in claude.ai do not show. The `read:compliance_org_data` scope grants such reads while the Compliance API is on.

As for tracking, the Compliance API Activity Feed can record these downloads, but it isn't guaranteed to. A missing entry in the feed therefore doesn't establish that no download took place.